Asked about the weather in three cities, Claude may request several `get_weather` calls within a single Claude API response, because multiple calls per response are allowed by default. An application that wants those lookups one at a time can cap each response at a single tool call. The cap is a boolean added to `tool_choice`, the object that controls when Claude uses tools, and its name is `disable_parallel_tool_use`:

```json
{
  "tool_choice": {"type": "auto", "disable_parallel_tool_use": true}
}
```